`-H "anthropic-version: 2026-10-21"` is the cURL option that makes a Claude API request use API version `2026-10-21` when no SDK is involved. It sits beside the `x-api-key` header, which carries the API key, and the `content-type` header:

```bash
curl https://api.anthropic.com/v1/messages \
  -H "x-api-key: $ANTHROPIC_API_KEY" \
  -H "anthropic-version: 2026-10-21" \
  -H "content-type: application/json" \
  -d '{
    "model": "claude-opus-5-6",
    "max_tokens": 1024,
    "messages": [{"role": "user", "content": "Name three rivers in Europe"}]
  }'
```

Callers that use an Anthropic SDK upgrade the SDK instead, because its major version decides the API version.